**Does working in Word come with its own allowance?**

Sam, a translator on a Claude Pro plan, uses Claude heavily during the day. He figures that moving his editing into Microsoft Word might give him a separate pool of usage, and he wonders whether he needs a new login for it.

Neither is the case. Use of Claude for Word, the add-in that brings Claude into Word, is associated with the user's existing Claude account and is subject to the same usage limits. Sam installs the add-in from the Claude for Microsoft 365 listing on Microsoft AppSource, opens Word, activates it, and signs in with the Claude account he already has.

The add-in is generally available to Pro, Max, Team, and Enterprise plans, so his Pro plan qualifies, and he should plan his Word work around the limits his account already carries.